**Sent a broken zip to the marketplace validator as a test. No exception. Bug?**

That is the designed behavior. The Claude Enterprise Plugins API's `validate_archive` and `validate_repository` endpoints return problems with marketplace content inside the report rather than as HTTP errors. Even an archive or repository that cannot be read at all produces a successful request whose report has `valid: false`. HTTP success tells you only that the request itself was accepted, so your code has to read `valid` to learn the verdict. With the Python SDK:

```python
client = anthropic.Anthropic()

with open("marketplace.zip", "rb") as archive:
    report = client.organization.plugin_marketplaces.validate_archive(archive=archive)

if not report.valid:
    raise SystemExit("Marketplace content failed validation")
```

For an unreadable upload like yours, the report's `manifest_error` and `manifest_error_code` fields are set.